A warehouse app has a tool that reads barcodes from shelf photos. When a scan fails, the developer plans to pack the blurry photo into the failure report that goes back to Claude, alongside a short explanation.

That plan runs into a content rule. In the Anthropic TypeScript SDK, a tool's `run` function reports a failure to the model by throwing `ToolError`, and the class must be given a string or text blocks. The reason lies in the Claude API, which rejects an error tool result that holds any other content, so an image block cannot travel this way.

The failure should be put into words:

```typescript
import { ToolError } from "@anthropic-ai/sdk/resources/beta/messages";

// inside the tool's run function
throw new ToolError(`No barcode found in photo: ${input.photoId}`);
```

If the model needs to see the photo itself, the tool returns the image from `run` and does not throw.